Opening times at a ski resort's reservations desk change every season, and the systems coordinator would like to update them from a spreadsheet and see which call lines and routing paths depend on them.

Zoom Contact Center calls these business hours. According to the granular scopes reference in the Zoom plugin for Claude (`anthropics/knowledge-work-plugins`), the OAuth scopes, meaning the permission strings an app requests, use the singular `business_hour` resource for create, get, update and delete:

```
contact_center:write:business_hour:admin
contact_center:read:business_hour:admin
contact_center:update:business_hour:admin
contact_center:delete:business_hour:admin
```

Listing all business hours takes `contact_center:read:list_business_hours:admin`. To list the business hours' queues he adds `contact_center:read:business_hours_queue:admin`, and to list their flows he adds `contact_center:read:business_hours_flow:admin`. Those last three names switch to the plural `business_hours`, so he copies each one exactly as listed.